The full name of `GoogleCredentials` is `com.google.auth.oauth2.GoogleCredentials`. The class is used alongside the cloud platform artifacts of the Anthropic Java SDK, the add-on dependencies for reaching Claude through a cloud platform. It does not belong to any `com.anthropic` package, so its import line looks different from those for SDK types such as `AnthropicClient`.

```java
import com.anthropic.client.AnthropicClient;
import com.google.auth.oauth2.GoogleCredentials;
```